**Is it okay to put an API key in an internal Agent Skill?**

*Our Skill needs a token for an internal service. It's only for our own team, so I figured pasting it into the script is harmless. Any reason not to?*

Keep it out of the Skill. API keys, tokens and passwords written into an Agent Skill's files or scripts end up exposed in two places: your Git history and the context window. Hardcoded credentials are therefore a High-concern indicator in the enterprise risk assessment, and the review checklist that catches them covers internal contributors too.

Supply the token through an environment variable or a secure credential store. Credentials should never appear in Skill content, whether in a script or a markdown file.